# Practice set: predict the `reach` value

In the Plugins API for Claude Enterprise organizations, each plugin version has a `reach` of `remote`, `privileged`, `contained`, or `null`. Assume each version below is stored today and declares no MCP server or CLI unless stated.

1. Two skills plus a `.lsp.json` file at the plugin's root.
2. One command and a hook that only posts to a URL.
3. A skill whose frontmatter reads as follows, with nothing else notable:

```yaml
---
allowed-tools: AskUserQuestion, TodoWrite
---
```

4. A general Markdown file, neither a skill nor a command, whose `allowed-tools` frontmatter names `ToolSearch` and some fourth tool outside the exempt set.
5. A command whose body turns into shell-command syntax only after an argument is filled in.
6. An MCP server alongside a `SKILL.md` that could not be read.
7. The version from item 6 without the MCP server.

## Answers

1. `privileged`. The root file counts as an LSP (Language Server Protocol) server. A `monitors/monitors.json` file, any file in a root `workflows/` folder, or app settings would have the same result.
2. `privileged`. Every hook type counts. It acts where the session runs, perhaps on the member's computer, and sends data elsewhere.
3. `contained`. A value limited to `AskUserQuestion`, `TodoWrite`, and `ToolSearch` is ignored, as is an empty one.
4. `privileged`. The pre-approval rule covers any Markdown file, and one non-exempt tool is enough.
5. `privileged`. Claude Code can run a shell command below the frontmatter before the text goes to Claude, and text that an argument or plugin option can convert into one is treated alike.
6. `remote`. The unreadable file does not hide the server.
7. `null` or `privileged`, never `contained`. Read `null` as unclassified.